**Q: Before I type anything into Claude Cowork, is there setup I'm supposed to do? I assumed I'd just open it and ask.**

There are two setup steps between opening Claude and writing your request. The order for delegating a task to Claude Cowork is:

1. Open Claude.
2. Choose where the context for the task lives. In the desktop app, that is a folder on your computer. Otherwise, it is a project.
3. Turn on any connectors that hold relevant context for the task.
4. Write your prompt.

Steps 2 and 3 matter because Cowork is only as good as the context you point it at, and they are where you give Claude the material that your prompt will refer to.